Greta is wiring an OAuth library into her Model Context Protocol (MCP) client, a browser-based research helper. The library's configuration asks how the challenge for the sign-in code should be produced, and she isn't sure which value to enter.

The setting is the PKCE code challenge method. PKCE protects an authorization code by having the client create a secret verifier-challenge pair, so that only the original requestor can redeem the code for tokens. Under the MCP authorization specification (version 2026-07-28), MCP clients MUST use the `S256` code challenge method when they are technically capable of it, as OAuth 2.1 Section 4.1.1 requires.

The rule is conditional only on technical capability. Greta's library can produce `S256` challenges, so the requirement applies to her client, and she sets the method to `S256`.